An employment question sometimes arrives without a state or country attached. If it concerns one employee, the place where that employee works settles the matter. If it concerns policy, the research goes to whichever jurisdictions among the employer's locations are likeliest to be strictest on that point. Claude may also ask the user, or answer for the state with the most employees while noting that choice. This guidance to Claude comes from wage-hour-qa, a skill in the employment-legal plugin of Anthropic's anthropics/claude-for-legal repository.